**Does `billing_policy` work everywhere in the Claude API?**

*I assumed any call could carry it and land on my customer's bill.*

It works on two endpoints only. Linked billing, the beta feature of Claude Platform OAuth that lets a customer pay for your app's Claude usage through their own Claude organization, can charge a customer on the Messages API (`/v1/messages`) and on the OpenAI SDK compatibility endpoint (`/v1/chat/completions`).

The Messages API has one exception: a request that uses billable code execution can't bill a customer, and the API refuses it with a 400. Send that request as one you pay for, with `bill_to` set to `self` or with no `billing_policy`. Requests that do send `billing_policy` need the `user-profiles-billing-2026-10-01` beta header.